Checking the status of a Claude Managed Agents session, or reading its usage, needs the session's ID and one request. Both values are properties of the session object, available as `session.status` and `session.usage`. A TypeScript program obtains that object by passing an ID such as `sesn_011CZxAbc123Def456` to the beta method `client.beta.sessions.retrieve`.

```typescript
const sessionId = "sesn_011CZxAbc123Def456";
const session = await client.beta.sessions.retrieve(sessionId);
console.log(session.status);
console.log(session.usage);
```